**AWS, Google Cloud, Microsoft, or direct: the same status**

Three routes through AWS share a stable marking: Claude Platform on AWS, Amazon Bedrock, and Amazon Bedrock (bedrock-runtime). So do both forms of Claude Models on Google Cloud, the Google managed one and the Anthropic managed one. Microsoft Foundry and the Claude API complete the set. The feature marked stable across all of these is prefix checks on thinking blocks, the comparison of `system`, `tools`, and earlier messages made when thinking goes back to a Claude model with preserved thinking.